Augment Code, which uses Claude on Google Cloud's Vertex AI to help developers work in large codebases, has two results reported in Anthropic's guide "Building effective AI agents." One of its enterprise customers completed a project in 2 weeks, after that customer's CTO had estimated it would take 4-8 months. Developer onboarding also accelerated, going from weeks to 1-2 days.